An engineering manager hands Claude three jobs in Slack before a long meeting and wants to know which ones will still need her afterward. With Claude Tag (Claude in Slack), the answer depends on how she words the ending of each job, because the end condition in a task decides who closes its thread.

| End condition | Who closes it | Example |
| :- | :- | :- |
| An objective check passes | Claude, on its own | "Done when CI is green" |
| She approves a prepared result | She does, with one click | "Draft the status memo and post it here for approval" |
| She chooses between options | She does, with one word | "Research approaches A and B and recommend one" |

A job tied to an objective check can finish without her, provided Claude can observe that check. The memo and the recommendation will wait for her click or her word.